Priya leads application security at a logistics company whose developers merge code all day. Her complaint is that the last security scan is always out of date, and she can never tell which of its results were fixed.

On October 21, 2026, Anthropic announced a new version of Claude Security, its product for finding vulnerabilities in code, that addresses both problems. It monitors repositories continuously as code changes instead of waiting for someone to start a scan, and it tracks findings until they are fixed. It also learns from context that a team adds about its environment and connects to other tools through an API and through MCP. The new version became available that same day in public beta for Claude Enterprise customers, so Priya's company needs to be on Claude Enterprise to use it.